Four programs are listed for calling germline variants in nf-core/sarek 3.7.1: GATK HaplotypeCaller, FreeBayes, DeepVariant and Strelka2 in its germline role. A GPU is optional for DeepVariant, but using one depends on having the NVIDIA Docker runtime configured. Anthropic's Bio-Research plugin gives the name that selects each program in the `--tools` parameter, which in the same order are `haplotypecaller`, `freebayes`, `deepvariant` and `strelka`.